Priyanka leads a product launch and keeps a Claude project for it. Her company has many internal sites, and she'd like the project to draw on the launch team's site alone so that answers stay on topic. She looks for a setting that lists approved sites and finds none.

No such setting exists for Claude's Microsoft 365 connector. Sites.Selected is not supported, so the connector can't be scoped to an allowlist of specific SharePoint sites, and a project can't be pointed at one site. With her work or school account connected, the connector searches across all SharePoint content that Priyanka already has permission to access. That includes team sites, communication sites and document libraries, so the launch site is searchable along with every other site that is open to her.